**Seeing a summary of Claude Fable 5.2's reasoning**

To read a summary of Claude Fable 5.2's thinking, a Claude API request has to ask for it:

```json
{
  "model": "claude-fable-5-2",
  "thinking": {"type": "adaptive", "display": "summarized"}
}
```

The same step is needed on Fable 5.1 and 5, Mythos 5.2, 5.1, 5 and Preview, Haiku 5.5, Sonnet 5.6, 5.5 and 5, and Opus 5.6, 5.5, 5, 4.8 and 4.7. Left unset, `thinking.display` on all of these models falls back to `"omitted"`, which returns no thinking text.